Telling a model to ignore something leaves that thing exactly where it was. If expected answers sit in a location that a Claude API agent can read during an eval, a "don't look" line in the prompt protects nothing. The fix is to change the setup so the agent cannot get to them by any means. The rule that ground truth be unreachable by the model under test has to be met structurally.